**`sources.model.slack_grid_channel` and `sources.reply_mode.slack_grid_channel`**

`slack_grid_channel` is a settings level under `sources.model` and `sources.reply_mode` in `anthropic_beta_claude_tag_slack_channel`, the Anthropic Terraform provider's data source for a Slack channel set up for Claude Tag. It holds a nested `slack` attribute, described as "Slack's own identifiers for the channel under that other workspace." Inside are two read-only strings: `channel_id`, which starts with `C` or `G`, such as `C0456EFGH`, and `workspace_id`, which starts with `T`, such as `T0123ABCD`.

```
sources.model.slack_grid_channel.slack.channel_id     # e.g. "C0456EFGH"
sources.model.slack_grid_channel.slack.workspace_id   # e.g. "T0123ABCD"
```